**`CMA_STORE__CREDENTIALS_ENCRYPTION_KEY`**

`CMA_STORE__CREDENTIALS_ENCRYPTION_KEY` is the key with which a self-hosted Claude Managed Agents server encrypts its stored secrets. In the Compose quickstart it is one line of the `.env` file, and it is the only generated value there that uses base64 output. The database password and the server API key both come from `openssl rand -hex 32`.

```bash
CMA_STORE__CREDENTIALS_ENCRYPTION_KEY=$(openssl rand -base64 32)
```